**How to join a Zoom Video SDK session from headless Linux**

Docker containers and WSL have no physical audio devices. The Video SDK for Linux guide in the partner-built Zoom plugin (anthropics/knowledge-work-plugins) handles this with a virtual audio speaker for receiving and a virtual mic for sending.

1. Create the SDK singleton with `CreateZoomVideoSDKObj()`.
2. Register your event delegate, a class derived from `IZoomVideoSDKDelegate`, by passing it to `addListener`.
3. Fill in a `ZoomVideoSDKSessionContext`. The guide's example sets a session name, a user name, a JWT token, two audio options and one video option, and adds `virtualAudioSpeaker` for the headless case.
4. Call `joinSession`, which returns an `IZoomVideoSDKSession*`.

```cpp
IZoomVideoSDK* sdk = CreateZoomVideoSDKObj();
sdk->addListener(new MyDelegate());

ZoomVideoSDKSessionContext ctx;
ctx.sessionName = "my-session";
ctx.userName = "Linux Bot";
ctx.token = "jwt-token";
ctx.audioOption.connect = true;
ctx.audioOption.mute = false;
ctx.videoOption.localVideoOn = false;

// For headless: add virtual speaker
ctx.virtualAudioSpeaker = new VirtualSpeaker();

IZoomVideoSDKSession* session = sdk->joinSession(ctx);
```

The guide's full headless solution sets three things on the context ahead of the join: `virtualAudioSpeaker`, `virtualAudioMic` and `audioOption.connect = true`. The code above covers the first and third, so add the mic in the same place.

Your speaker class implements `IZoomVideoSDKVirtualAudioSpeaker`, which receives audio in three ways:

- `onVirtualSpeakerMixedAudioReceived(AudioRawData*)` delivers mixed audio, which the example says you may process or discard.
- `onVirtualSpeakerOneWayAudioReceived(AudioRawData*, IZoomVideoSDKUser*)` delivers audio for one user at a time.
- `onVirtualSpeakerSharedAudioReceived(AudioRawData*)` delivers share audio.